**What prevails when a template and the law differ**

If a jurisdiction's pattern jury instruction or governing statute words the elements of a claim differently from a prepared list, the instruction or statute wins every time. The prepared list serves only as a baseline and has no authority of its own. That rule governs `element-templates.md`, the library of cause-of-action and defense elements used by the claim-chart skill in Anthropic's claude-for-legal repository.